**Confirming filing dates before acting on them**

Every filing deadline should be confirmed before anyone relies on it, with the registered agent or directly with the relevant Secretary of State, because state rules can change after a reference list is compiled. Anthropic's claude-for-legal corporate-legal plugin gives this warning about its own data: the deadlines it works from might be out of step with current requirements and do not amount to legal advice. The caution applies to the filing deadline reference table inside the entity-compliance skill.